**Is there any way for an MCP agent to do something when an email comes in, without me typing a prompt?**

Yes, that is what MCP Events is for. It is an official extension to the Model Context Protocol, identified as `io.modelcontextprotocol/events` and currently in Beta. Core MCP is request-driven: a user or a model asks, and a server answers. With the Events extension, a client can subscribe to things that happen in upstream systems, such as a new email, a push to a repository or a production incident. The subscription can carry arguments that narrow what it receives. When a matching event occurs, an agent can react to it, even if no user is present at that moment.